"Any news on the build?" the user asks, after Claude's last reply ended its turn. What the application sends depends on the build. If it is unfinished, the question goes out normally and the call stays in the running state. If it has finished, one `user` message carries the `tool_result` first and the question after it. On Claude Haiku 5.5, the result is sent alone and the question follows Claude's response. The result delivered here is a late result of async tools on the Claude Messages API.